At a regional insurer, Kwame's analysts keep their transformations in a dbt project, while the engineering side schedules everything else in Apache Airflow. The two live apart, and Kwame has been asked to get the transformations running with the rest of the pipelines.

The Data Engineering plugin, available through the Claude plugin marketplace, integrates dbt projects into Airflow using Astronomer Cosmos. Cosmos is the piece that the plugin relies on to bring the dbt project into the Airflow environment. The integration supports multiple execution modes and multiple parsing strategies, so Kwame has more than one option for how the project is run and how it is parsed. dbt integration is also one of the areas covered by the plugin's more than 30 specialized skills. To begin, he can give the command "Set up a dbt project with Cosmos in my Airflow environment".